**Sequence: the closing steps of a `/written-consent` run**

This is the order of events near the end of the `/written-consent` skill, which belongs to the corporate-legal plugin in Anthropic's claude-for-legal GitHub repository and drafts unanimous written consents for boards and committees acting without a meeting.

**Step 4.5, the consequential-action gate.** Before any output, the skill has Claude read `## Who's using this` in `~/.claude/plugins/config/claude-for-legal/corporate-legal/CLAUDE.md`. A Role of Non-lawyer triggers a question about whether the user has reviewed the consent with an attorney. The question is asked because an executed consent binds the entity and becomes a corporate record.

**Step 5, output.** Four items are produced:

1. The consent draft, complete and ready to review and circulate.
2. A signatory checklist.
3. Review prompts to check before circulating.
4. A pre-execution note prepended to the draft.

**Labelling during Step 5.** The skill regards the executed consent as a corporate record that is not privileged, so Claude is told to leave the work-product header off the consent as circulated. Drafting notes, the signatory tracker and the analysis count as work product and do receive the header. Its text comes from `## Outputs` in the same CLAUDE.md file and varies with the user's role.

**Before circulation, for major transactions.** A finished draft is not a substitute for outside counsel's review. The skill says that it does not replace that review and describes its scope warning about major actions as "genuine, not boilerplate."